The designer of a language-school app for Android wants an icon that appears when Zoom's AI assistant is on, plus a small badge when automatic summaries are offered. The developer needs calls that answer both questions.

In the Zoom Meeting SDK for Android, `InMeetingAICompanionController` supplies them, as shown in the AI Companion reference of the partner-built Zoom plugin for Claude in Anthropic's knowledge-work-plugins repository. `isAICompanionEnabled()` reports whether AI Companion is enabled for this meeting. `getAvailableFeatures()` returns a `List<AICompanionFeature>`. `isFeatureAvailable(...)` tests one specific feature, such as `AICompanionFeature.SMART_SUMMARY`, the auto-generated meeting summary.

With the controller stored in `aiController`:

```java
boolean isEnabled = aiController.isAICompanionEnabled();

List<AICompanionFeature> features = aiController.getAvailableFeatures();
for (AICompanionFeature feature : features) {
    Log.d("AICompanion", "Feature available: " + feature.name());
}

boolean hasSummary = aiController.isFeatureAvailable(AICompanionFeature.SMART_SUMMARY);
```

The icon can follow `isEnabled`, and the badge can follow `hasSummary`.